In Claude Meetings, an organization can limit how replies from members' connectors post when a meeting has only members and trusted guests, meaning outsiders whom a member trusts. The Claude Compliance API reports the limit as `"members_choose"`, `"never_post"`, `"require_review"` or `"unspecified"`, or as null. If the earlier value, `previous_value`, is null, the organization had not set the limit and the choice was left to members. These changes arrive from `GET /v1/compliance/activities` in the `updates` array of a `ClaudeOrganizationSettingsUpdated` activity, under the `type` `claude_meetings_reply_limit_members`.